Before bringing AI agents into a shared workspace, a nonprofit's program director wants a short readiness check for her next staff meeting.

Anthropic's article "Building effective human-agent teams" offers five questions for teams laying that foundation:

1. Is all the information and access that agents and humans need both public and broadly searchable?
2. Can you write down your team's roster (humans and agents), and say what each member owns?
3. Does every human and agent on the team have access to the right tools to perform their job?
4. Do you have rubrics or tests for humans and agents to verify key work products?
5. Does your team have a clear north star that everyone can reference?

A north star, in the article's terms, is an ambitious, wide-reaching goal that helps a team decide which tasks and workstreams are the right ones.